Something odd followed a migration at a pet-care booking service. Conversations that were already open carried on normally, yet the notes they saved about each pet never showed up in the old store, and fresh conversations couldn't be started with the old setup. A teammate had archived the old agent and memory store that morning.

Both symptoms match how archiving works in Claude Managed Agents. New sessions can't reference an archived agent, environment or memory store. Existing sessions continue, but their writes don't reach a memory store that has been archived.

Archiving can't be undone, so the order of a migration matters. Point new sessions at the replacement resources first, let the sessions that still write to the old memory store finish, and archive only after that, as an explicit decision.